**Q: Beyond agents and calls, does the ThunderPhone connector cover account admin? Billing, webhooks, that sort of thing?**

It does. Through the ThunderPhone connector, Claude can check your balance and ThunderPhone's pricing, manage webhooks and integrations, and search the ThunderPhone docs. Tools in this area include `get_billing_summary`, `create_webhook_endpoint`, `create_integration` and `create_mcp_server`. You might, for instance, ask Claude what your balance is before launching a calling campaign, or have it search the ThunderPhone docs for a feature you haven't used yet. These functions sit alongside the connector's main job of building, testing and running AI phone agents on ThunderPhone's voice AI platform.